**The `finally` block in `run_team`**

The `finally` block in `run_team`, the function that drives the fixed N-agent team in the Claude Cookbook's async multi-agent orchestration recipe (Anthropic Python SDK, `asyncio`), cleans up the helper agents. It follows a `try` that awaits the lead agent, so once the lead completes, the whole run is over. `helper_tasks` is the list of background `asyncio` tasks running the helpers. Each one is cancelled, and then all of them are awaited together with `return_exceptions=True`.

```python
finally:
    for t in helper_tasks:
        t.cancel()
    await asyncio.gather(*helper_tasks, return_exceptions=True)
```